City planners use an assistant in which Claude's code calls `model_bus_network`, a ridership model that needs around twenty-five minutes. The developer first thought of marking the call as still in progress and replying later.

On the Claude Messages API, that mark is the running result of async tools, a `tool_result` with `status: "running"`. It's unavailable here. The call came from Claude's code through programmatic tool calling, such calls can't be async, and the code waits only about 4 minutes for a final result.

The working pattern is to answer within that time with a final result that says the job goes on:

```json
{
  "role": "user",
  "content": [
    { "type": "tool_result", "tool_use_id": "toolu_01", "content": "Model run 7 has started and is still working. Call get_model_output for the results." }
  ]
}
```

Claude then collects the ridership figures from a later tool call, in this case to the team's own `get_model_output` tool.